**Building a plain text user message for a Managed Agents session in Go**

*The union types are tripping me up. All I want is to tell my agent "Review the auth module". Which structs nest inside which?*

For Claude Managed Agents (beta), the Go SDK nests them like this. The event passed to `client.Beta.Sessions.Events.Send` sets `OfUserMessage` to a pointer to `BetaManagedAgentsUserMessageEventParams`. Its `Content` field is a slice of `BetaManagedAgentsUserMessageEventParamsContentUnion`. Inside that slice, an element sets `OfText` to a pointer to `BetaManagedAgentsTextBlockParam`, whose `Text` field holds your string:

```go
_, err = client.Beta.Sessions.Events.Send(ctx, session.ID, anthropic.BetaSessionEventSendParams{
    Events: []anthropic.BetaManagedAgentsEventParamsUnion{{
        OfUserMessage: &anthropic.BetaManagedAgentsUserMessageEventParams{
            Content: []anthropic.BetaManagedAgentsUserMessageEventParamsContentUnion{{
                OfText: &anthropic.BetaManagedAgentsTextBlockParam{
                    Text: "Review the auth module",
                },
            }},
        },
    }},
})
if err != nil {
    panic(err)
}
```

`Text` takes a plain Go string, and `session.ID` identifies the session receiving the message.